**Q: How is Claude supposed to keep the "Worksheet tasks" row of the k12-lesson-differentiation science plan matched to what students actually get?**

Anthropic's `k12-lesson-differentiation` skill tells Claude to write that row last. For each tier, Claude is to read the final worksheet top to bottom and name every printed task in order: investigation and CER (Claim, Evidence, Reasoning) tasks with their printed scaffolds, such as "Observation sheet (structured), CER paragraph (frame)", tier-only add-ons or extension sub-parts by printed heading, the exit ticket, the "If you finish early" anchor task and the Reflect prompt. Items are listed without restating their text. Nothing unprinted may be named, including "on request" supports or a planned organizer the worksheet dropped, and one tier's cell is never copied from another's.